One secret named `ANTHROPIC_ORG_KEY` sits in the vault of a podcast-hosting company. Dmitri, who manages it, assumed it would cover every organization-level data pull. It holds the key behind their Claude Enterprise adoption charts, and he planned to reuse it when adding an audit data feed.

That plan needs a second step. Audit and compliance data comes from Anthropic's Compliance API, and access to it has its own setup because this data uses its own key types. The instructions are at https://platform.claude.com/docs/en/manage-claude/compliance-api-access.

The key already in the vault is an Analytics API key: an Enterprise Admin API key created in claude.ai with the `read:analytics` scope. It works with the Claude Enterprise Analytics API and the Usage and Cost Analytics API. Dmitri should leave it serving those charts, follow the Compliance API setup separately, and store the resulting credential under its own name.